Developers who need the object shapes for Claude's settings in Slack channels and workspaces, or who need to look up the `error_code` strings those API calls define, will find both in one place. That place is the beta Claude Tag reference at `https://platform.claude.com/docs/en/api/beta/organization/claude_tag`. Settings types there include `BetaClaudeTagSettingsCreate` and `BetaClaudeTagSettingsUpdate`, while error-detail types include `BetaDomainReadOnlyErrorDetails`, whose `error_code` is `"domain_read_only"`.